The `vendor-ai-review` skill, part of the `ai-governance-legal` plugin in Anthropic's claude-for-legal GitHub repository, reviews a vendor's AI terms from the buyer's side. It singles out the training-on-data clause, which covers whether the vendor may use API inputs to train or improve its models, as the clause most people miss. The skill calls it "almost always the most important term for any company with confidential or sensitive data" and says the vendor's position must be confirmed in writing, not assumed from reputation or prior experience.